Minutes after a brewery-inventory assistant's admin accepted Anthropic's terms, the developer's trial call on the Claude API came back with a `400` error about the model's data retention requirements. The call used the workspace reserved for breweries that qualify for zero data retention (ZDR) and a model that the terms cover.

This result is expected. Until ZDR access is on, such a request returns either a `404` or the `400` error for model-specific data retention requirements. Turning on 30-day retention in that workspace to clear the error is the wrong fix, because the workspace for eligible end customers must not have standard retention.

The developer leaves the setting alone, keeps eligible traffic where it is, and contacts the Anthropic account team if the error continues. The same test applies on Claude Platform on AWS and Claude Models on Google Cloud (Anthropic managed).